**How do I tell which sessions could lose their `/workspace` volume?**

*Upgrading self-hosted Claude Managed Agents from a release at or below 0.16.0 on Kubernetes. How do I list the at-risk sessions?*

Search the log of the dispatcher, which manages an environment's sandboxes. While the old release is still running, run this for each environment, replacing `cma` after `-n` with that environment's namespace:

```bash
kubectl -n cma logs deployment/cma-dispatcher --since=6m \
  | grep "could not check the claim's session" | grep "403 Forbidden"
```

Every matching line names a session after `session_id`. The dispatcher writes these lines every 5 minutes, so if a session you expect is missing, wait and run the command again. The upgrade can permanently delete the volumes of sessions that were deleted or lost in a restore, so copy needed files first.